**Q: Why does the Claude apps gateway want a database? I assumed it was a stateless proxy and I could drop the `store` part. And what is `session` for?**

Neither can be dropped, since both `store` and `session` are among the five required sections of the Claude apps gateway's `gateway.yaml`. The `store` section points the gateway at PostgreSQL, where it keeps device grants and rate-limit counters, so the gateway does hold state. The `session` section deals with the bearer tokens that the gateway itself mints, and it is where you configure their secret and their lifetime. Keep secret values such as `jwt_secret` and `postgres_url` out of the file itself by referencing them as `${VAR}` (an environment variable) or `${file:/path}` (a file).